To find out which Claude Code hook is slow, look for its duration, which is logged with the command, plugin and outcome once a command hook on a tool call, prompt, SessionStart or Stop finishes. To catch a misspelled frontmatter field in a custom agent file, look for the named unrecognized field and its typo hint. Both appear in the output of the `--debug` flag, as improved on October 9, 2026, in Claude Code 2.1.296.